**The merged skill list in SEP-2640's host sketch**

The merged skill list described in the illustrative host sketch of SEP-2640 (Model Context Protocol Skills Extension, created 2026-04-23) appears in two places. In the model's context, it gives each enabled skill's `name` and `description`, with filesystem and MCP-served skills mixed, plus the skill's identity: the host's label for the originating server and the `SKILL.md` URI. The model passes that identity to load the skill. In the host application's UI, the same list lets users inspect skills, enable or disable each one, and see which server provided it.